An IT administrator at a logistics firm is asked to approve a plugin for the support team. He notices that it comes set up for certain products, several of which his company does not use, and he asks whether the team would have to switch vendors.

It would not, provided its tools have MCP servers. The CONNECTORS.md file of the Customer Support plugin in anthropics/knowledge-work-plugins says plugins are tool-agnostic: their workflows are described in terms of categories, such as support platform, CRM and chat, rather than specific products. The plugin's `.mcp.json` file pre-configures particular MCP servers, yet any MCP server in the same category works. The administrator can therefore match each tool the company already owns to a category and check that an MCP server is available for it, without treating the pre-configured list as a requirement.